The prompt tools endpoints under `/v1/experimental/` on Claude Platform were marked for retirement in a July 17, 2026 announcement. Each had one job:

- `/v1/experimental/generate_prompt` generated prompts.
- `/v1/experimental/improve_prompt` improved prompts.
- `/v1/experimental/templatize_prompt` templatized prompts.

Their retirement was scheduled for August 17, 2026, alongside the legacy Workbench in the Claude Console. Once the endpoints are removed, requests to them return an error.